TooFrequentCall is reason 6 of the `onVideoCanvasSubscribeFail` callback in the Zoom Video SDK for Windows. The Zoom plugin's "Common Issues" guide explains that it appears when an app calls subscribe too frequently. Its fix is to insert a `Sleep(200)` delay between successive `subscribeWithView` calls, as in this example with two window handles, `hwnd1` and `hwnd2`.

```cpp
canvas->subscribeWithView(hwnd1, ...);
Sleep(200);  // Add delay
canvas->subscribeWithView(hwnd2, ...);
```